**Q: How do I connect Breezing to Claude?**

Setting up the connector for Breezing, the crypto accounting software, takes four steps:

1. Sign in to Breezing.
2. Create an API key under Company settings.
3. Add the Breezing connector in Claude.
4. Paste the key on the authorization page.

The key determines what the connector can reach. It is scoped to the companies you choose, with read or write permission for each one, and you can revoke it at any time. Documentation for the connector is at https://learn.breezing.io/mcp/introduction.